# Review comments on a team runbook for Claude Code plugin updates

The draft runbook under review says:

```text
Plugin out of date or missing packages in the desktop app?
1. On your laptop, run: claude plugin update formatter@my-marketplace --scope project
2. If auto-update isn't working, fix your settings and keep working.
3. Repeat step 1 until the package note goes away.
```

**Step 1 overlooks SSH sessions.** For a marketplace plugin that is stale in the Claude Code desktop app and isn't on your claude.ai account, the terminal belongs in the session's folder. With an SSH session, the plugin may live on the SSH host or on the laptop, so open a terminal on each. Run `claude plugin list` in both, and run `claude plugin update` wherever the plugin is listed, once per scope. Add a final action of starting a new desktop app session.

**Step 2 omits a tool and a restart.** Settings errors stop plugin auto-update in the desktop app's local sessions. `claude doctor`, run in a terminal in the session's folder, finds them. Once auto-update or settings have been changed, quit and reopen the desktop app.

**Step 3 can loop forever.** A note reading `were not installed, because ...` means the plugin's dependency install can't run at all, and updating installs nothing while the named reason remains. If that reason is the lockfile (Yarn, pnpm, or `bun.lockb`, for example), replacing it is the plugin author's job. If the lockfile's package manager is absent from the computer, install it first and update the plugin afterward.